**Our system prompt is frozen and shared across services. Can a Claude agent still be told how much time has gone by?**

It can, because Anthropic's elapsed-time technique never edits the system prompt. Before each request to the Claude API, including the very first, your loop adds the elapsed time in whole seconds, written like `[elapsed 252s]`, to the end of the newest `user` message.

Leave the earlier stamps in the conversation exactly where you put them. With the history untouched, the prefix that prompt caching stored still matches on the following request. Anthropic measured this format on Claude Opus 5.5, together with a "Time matters here" sentence placed at the end of the task in the first `user` message.